**Controlling content in Claude: two roles, two sets of tools**

Anthropic supports several ways for people to control their content and personal information in connection with Claude. Which route applies depends on who you are and where the content shows up.

The first role is the site owner. When Claude uses web search, its outputs can draw on pages from the web, and the owner of a website can control what from that site appears in those outputs. The best method is to take the material down. Removing content from your own site is the best way to ensure it won't appear in Claude outputs when Claude searches the web, and this holds for all content types.

The second role is the Claude user or member of the public. This person does not need to own a website. They can report problematic content that another user has shared publicly, or problematic content that they received in a Claude output. For a shared Claude conversation, there are two ways to ask for content to be blocked or removed: press the "report" button on the shared content itself, or fill in Anthropic's standalone reporting form. Both cover all content within the shared conversation.

Misuse has consequences on both sides. Anthropic reserves the right to suspend users who frequently provide manifestly illegal content. It also reserves the right to stop processing notices from users who frequently submit notices that are manifestly unfounded. In either case, Anthropic gives a warning before the suspension takes effect.